Agent Proxy, the proxy that handles network requests from a Claude Tag (Claude in Slack) channel's sandbox, carries only HTTP and HTTPS. A protocol that isn't HTTP, such as SSH, can't cross it. A domain entry, the bundle setting that allows a hostname with no credential attached, applies to requests the proxy forwards, so adding one doesn't make a host reachable over SSH.